CMEK, a customer-managed encryption key, limits several features on Claude Enterprise. Artifacts can be shared within the organization but not publicly. Response ratings are off, so members can't give Claude's responses a thumbs up or thumbs down. Skill and plugin security scanning is off as well: the setting can't be turned on, and skills and plugins are installed without a scan.